Silence about a defect's history gets read as "no recurrence", which claims much more than the evidence can bear and is the wrong thing to tell a quality manager. So where a plant lacks a quality document library, or has one with nothing on the part, Claude is instructed to state "no searchable history available." The `ncr-writeup` skill in Anthropic's Claude for Manufacturing plugin takes this rule from the shared `absent-is-not-zero.md` file and gives the case its own value, `no_searchable_history`, deliberately distinct from `first_occurrence`.